The Admin Console's lists of seat tiers and directory groups were improved in Claude for Government release 2026.12.16.1. Long dropdowns gained a search box, and the tiers and groups that the organization uses moved to the top. On the **Tiers** page, a switch below the list showed the tiers that the organization has no seats on.